# Worked example: streaming a story that halts at a marker (Claude Messages API)

A writing tool wants to show text as it is generated and to stop at the end of one scene. Three optional parameters of `POST /v1/messages` cover this.

```json
{
  "model": "claude-haiku-5-5",
  "max_tokens": 1024,
  "system": "You write short fiction. After the first scene, write END_SCENE.",
  "stop_sequences": ["END_SCENE"],
  "stream": true,
  "messages": [{"role": "user", "content": "Begin a story set in a lighthouse."}]
}
```

The `system` field is the system prompt, the place for context and instructions such as a role or goal. Here it is a string, though an array of text blocks is equally valid.

With `stream` set to `true`, the response arrives incrementally as server-sent events. An SDK given `stream: true` hands back the raw event stream. Developers working in the TypeScript, Python or Ruby SDK are advised to call `messages.stream()` instead, which sets `stream` itself and gathers the events into the final message.

Once the message is complete, the tool reads `stop_reason`. Two outcomes matter for this request:

- If `claude-haiku-5-5` produces `END_SCENE`, generation stops there. `stop_reason` is `"stop_sequence"`, and the response field `stop_sequence` contains `END_SCENE`.
- If it completes its turn naturally without producing the marker, `stop_reason` is `"end_turn"`.

The names differ by one letter: the request parameter `stop_sequences` is a plural array of custom strings, while the response field `stop_sequence` reports the one that matched. With several markers in the array, that field shows which of them ended the output.